**I got my workspaces from the Claude Tag API and planned to feed each `slws_` ID into List Slack Channels. Is that the right identifier?**

It's the wrong one for this call. List Slack Channels expects Slack's own workspace ID, a value like `T01ABCD2EFG`, and not the `slws_` ID. Take it from the `slack` object on each workspace that List Slack Workspaces returns. The field name depends on the SDK language:

- Base field name: `slack.workspace_id`
- Java: `slack.workspaceId`
- PHP: `slack.workspaceID`
- C# and Go: `Slack.WorkspaceID`

Keep the `slws_` IDs anyway, because an audit uses them to match Bundle targets to workspaces. The Claude Tag API is a beta available to Claude Enterprise organizations only.